A port operator's plugin viewer has two display states, "scanned" and "scanning," and it breaks on records where the scan information is empty.

The Claude Enterprise Plugins API gives the viewer four cases to handle. `content_scan`, the scan result for the version members are served, is `null` as a whole when that version was never scanned. Otherwise its `status` is one of three values:

- `processing` while the scan runs
- `completed` when the scan is done
- `errored` when no result can be reported

The object describes one scan only. For a version with several scans, the API reports the newest completed one, if there is one. It keeps doing so when a later scan is `processing` or `errored`. A `completed` label in the viewer therefore does not show that the most recent scan attempt finished.